**Agents and connectors in Claude for Legal**

Agents in Claude for Legal live in `<plugin>/agents/` and are scheduled or event-driven workflows, such as the renewal watcher, docket watcher and reg-change monitor. They run in the background and either post to a channel or write a file. Connectors are a separate piece: MCP (Model Context Protocol) servers configured in each plugin's `.mcp.json`. They wire Claude to CLM (contract lifecycle management), DMS (document management system), e-discovery, research and productivity systems.